**The `target` argument of `claude plugin eval`**

`target` tells `claude plugin eval` (Claude Code v2.1.269 or later) what to test. It is optional and falls back to the current directory. Accepted forms:

- A plugin directory
- One `prompt.md` or `case.yaml` file
- An installed plugin, written `name` or `name@marketplace`
- `name@skills-dir`
- `name@inline`, for a plugin folder loaded with `--plugin-dir`; this form needs Claude Code v2.1.349 or later

```bash
claude plugin eval formatter@my-marketplace
```